A tool call test exercises a Claude Enterprise MCP tunnel by calling a tool on the MCP server behind it. Its job is to check the server's tools, and it is a separate step from verifying OAuth sign-in. The sign-in check comes first and ends when the server's connector, its entry in claude.ai, shows as connected after you sign in and approve access. Test the tunnel with a tool call after that.